**Post-incident review: an Activity Feed exporter failed during a key change**

*Background.* A scheduled job pages through the Compliance API Activity Feed with a Compliance Access Key and saves its pagination cursor, the marker of how far it has read, between runs.

*What happened.* An engineer began a routine key change by deleting the old key, planning to deploy the replacement later that day. The exporter's next request failed, and it stayed down until the new key was in place. During recovery, a second engineer proposed discarding the saved cursor and reading the feed again from the start, on the assumption that the cursor belonged to the deleted key.

*Cause.* The first engineer expected an overlap period. There is none: deleting a Compliance Access Key or a Console Admin API key takes effect on the next request. Nothing had forced the timing either, because Compliance Access Keys do not expire on their own.

*What went well.* The cursor was kept. Compliance API cursors are scoped to the organization and not to the key, so one stored before a rotation is still valid after it. The exporter resumed where it had stopped.

*Corrective actions.* Planned rotations now follow this order:

1. Create a new key that has the same scopes as the old one.
2. Update the exporter to use it, leaving the saved cursor untouched.
3. Verify that the exporter succeeds with the new key.
4. Delete the old key.

The procedure also carries a note for jobs that use a Console Admin API key: a replacement created while the Safety Cases API is available gets the Safety Cases scopes as well. A leaked key is the exception to this order and is deleted immediately.